Some connectors in a Claude Enterprise organization were added by an automated Anthropic process, without a member or an API key. Those converted from earlier Gmail, Google Calendar and Google Drive integrations carry the value `connector-migration`, while the organization's default connectors added by that kind of process carry `default-connectors`. The beta Claude Connectors API puts this value in `service`, inside a `created_by` of type `system_actor`, and on a Connector it is always set.